A local session transcript from the Compliance API covers a session that a user ran on their machine or in a Claude add-in while signed in with a Claude Enterprise account, for example in Cowork or Claude Code. Capture happens only as the session's requests reach the Claude API. The transcript therefore shows what Claude was asked to do and what it returned, and it omits on-device activity that never reached the API.